# Decision guide: extending the Slack × Claude Managed Agents quickstart

This guide covers the bridge in `managed-agents/slack` of the anthropics/claude-quickstarts repository, which lets Slack users @mention a Claude Managed Agent and receive the reply in the thread. Its README calls the bridge stateless: the session's `metadata` is the only routing state. Three questions help determine which production notes from its `skill.md` apply.

**Is the bridge leaving local development?**
During development an ngrok tunnel supplies the public HTTPS address for `/slack/events` and `/managed-agents/webhook`. In production a real deploy takes ngrok's place, and `skill.md` states that nothing else changes for this step.

**Will the app serve more than one Slack workspace?**
The quickstart posts replies using one static bot token, the `xoxb-` value stored in `SLACK_BOT_TOKEN`. A distributed app, which is a multi-workspace one, calls for two changes. The static token gives way to a per-team store keyed on `metadata.slack_team`, a value the bridge sets on the session at kickoff. The Slack OAuth flow must be added as well.

**Should the agent remember earlier messages in a thread?**
By default it does not. Each @mention opens a new Managed Agents session, which leaves no memory across turns. Where one-off answers are enough, that behavior can stay. Where threaded conversations are wanted, `skill.md` says to keep a cache from `thread_ts` (the thread value Slack includes in its event payload) to `session_id`, and to pass follow-up messages through `sessions.events.send` rather than starting over with `sessions.create`.